Should the daily spend go up? The owner of a meal-kit startup asks her growth lead this on a Monday morning, after one campaign had a strong weekend. The growth lead wants to look at the numbers properly before recommending more money.

For that check there is `tiktok-ads-auction-budget`, a skill in the TikTok Ads Optimizer - Automations.app plugin listed in the Claude marketplace. By the listing's description, the skill reviews four things on TikTok: spend pacing, bids, learning status and marginal cost. It does this review before proposing budget changes.

That order fits the growth lead's need, since any proposal follows an examination of the four factors. The skill is one of the plugin's 11 read-only agent skills, and what it offers on budgets is a proposal. The plugin is added through "Add to Claude" on its marketplace page.